Only two roles are open to someone invited to a Claude Enterprise organization through the Admin API: `user` or `managed`. The server picks the invite's expiry and reports it as `expires_at` in the response. For example, an invite with `invited_at` of `2026-07-06T16:20:11Z` can come back with `expires_at` of `2026-07-27T16:20:11Z`. The invitation email goes out as part of the same request, which is `POST /v1/organizations/invites`.